`mutation_kinds` appears on the `ccr_agent_proxy_rule_created` and `ccr_agent_proxy_rule_updated` activities of the Claude Compliance API (`GET /v1/compliance/activities`). This optional array names the kinds of change that an agent proxy rule makes to the outbound session requests it allows. Five values are possible: "inject_credential", "route_to", "set_header", "strip_header" and "unspecified". Each kind is listed once. On the updated activity, the array reflects the rule as it stands after the update.